**Hardcoding the browser overhead in a billing tracker**

*Our internal tracker adds a constant 6,610 tokens whenever the browser toolset is present. Good enough for chargebacks?*

Use it only as a rough guide. The overhead numbers for Claude's browser use tool (`browser_toolset_20260801`) are approximations, and they shift with the model and with which members are enabled: Claude Sonnet 5 is about 6,670, for instance. For chargebacks, record the `usage` that comes back in each Messages API response, since it reports the exact count for that request. When you need a figure before sending, such as for a pre-flight limit check, call the token counting endpoint, which gives an estimate in advance.